One 403 message that the Claude API sends to code in a `limited` Claude Managed Agents sandbox opens like this:

```text
Requests sent from a sandbox with restricted network access are not allowed to set
```

It marks a vault credential request that was refused because of the values it placed in `auth`, which C# and Go code writes as `Auth`. Sending the request from outside the sandbox is the remedy. The Managed Agents beta uses the header `managed-agents-2026-04-01`.